`scripts/batch.ts` is the route that the clinical-note-extract skill, in Anthropic's anthropics/healthcare repository, uses for larger corpora. The skill's normal workflow path tops out at a few dozen notes per call, because note text rides inline in `args`. The script reads files in trusted code and spawns one tool-disabled extraction per note with the same rules. Validation then runs over the resulting `records.jsonl`.

```
bun <this skill dir>/scripts/batch.ts <notes-dir> <schema.json> records.jsonl
```